**Decision guide: what to pass when uploading with the Claude Files API in PHP**

A call to `$client->files->upload()` in the Anthropic PHP SDK (0.43.0 or later, no beta header) involves two choices: how to supply the content, and whether the file should expire.

**Where is the content?**

- On disk: open it and wrap the handle, as in `FileParam::fromResource(fopen('upload_me.txt', 'r'), contentType: 'text/plain')`. The class is `Anthropic\Core\FileParam`. Skipping the wrapper does not work, since `file:` allows only a `FileParam` or a string and an unwrapped `fopen()` handle raises a `TypeError`.
- In a variable: use `FileParam::fromString($content, 'name.txt', contentType: 'text/plain')`, which attaches a filename and content type to the data.
- Known only by its path: open it first. A bare string given to `file:` becomes the file's contents, so passing a path uploads the text of the path.

**Should the file expire?**

- If it serves a bounded task, add `expiresInSeconds`. Valid values are whole numbers between 3,600 and 7,776,000 inclusive, meaning one hour to 90 days, measured from the upload.
- If the end of the task is uncertain, allow a margin within that range. The expiry chosen at upload is final and cannot be edited afterwards.
- If the aim is certainty that data gets deleted, expiry alone does not supply it. File expiry is not a guaranteed-deletion control, and Anthropic's File expiration guidance should be read before relying on it for data handling.